# Worked example: what a Claude Managed Agents project keeps after a test run (Python)

A developer has spent a week testing an agent with Claude Managed Agents (beta). She created one cloud environment, the sandbox configuration that sessions reference by ID, and started several sessions against it. Now she lists what the platform still holds.

**Environments.** These persist until they are archived or deleted. With the Python SDK she can review hers and retire it:

```python
# List environments
environments = client.beta.environments.list()

# Archive an environment (read-only, no new sessions)
client.beta.environments.archive(environment.id)

# Delete an environment
client.beta.environments.delete(environment.id)
```

Archiving makes the environment read-only and stops new sessions from using it. Deleting is the other option.

**Session transcripts.** A Managed Agents session is a stateful resource. Its transcript stays until she deletes it, so the transcripts from the test week go on her cleanup list as a second item next to the environment.

**Retention status.** She also notes how the product is classified. Managed Agents, cloud sandboxes included, is not eligible for zero data retention (ZDR). One exception exists: self-hosted Managed Agents under Legacy ZDR. Her environment was `type: cloud`, so her test sessions fall outside that exception.

**Scope.** The ZDR status, together with the product's ineligibility for HIPAA, applies to three endpoints:

* `/v1/agents`
* `/v1/sessions`
* `/v1/environments`

Her inventory therefore treats the agent, the sessions and the environment as covered by the same data-handling status, and records session transcripts as data that remains until she removes it.